**My wrapper library always fills in `response_format`, and uses the `text` type when I just want prose. Every such call to Claude through the OpenAI SDK fails. Surely plain text is harmless?**

Not here. Claude's OpenAI SDK compatibility layer, which lets OpenAI client code call the Claude API, accepts exactly one form of `response_format`: the `json_schema` type with `strict: true`. Anything else comes back as a 400 error, and that covers `text` as well as `json_object`. For the prose calls, have your wrapper drop the field from the request. For calls that need JSON, supply a `json_schema` with `strict: true`, and check the schema against the JSON Schema limitations of Claude's structured outputs feature, because those limitations apply through this layer too.